A help desk agent knows that a button label is wrong and could type the correction herself. Her obstacle is that the company's code has grown over years, and she has no idea which file holds the label.

Support staff at Gumroad, an e-commerce platform for digital creators, faced the same kind of obstacle. Gumroad chose Claude 3.5 Sonnet for coding tasks, and Vatsal Kaushik of its customer support team described the help in Anthropic's case study: "Claude is also quite accurate at locating the appropriate files and sections of the codebase that require editing."

Kaushik also explained why this matters: it saves a lot of time for customer supporters, who lack the contextual knowledge that engineers have when dealing with an evolved codebase.